**Five mistakes in hand-built requests to Claude on Agent Platform**

Shell scripts that call Claude Models on Google Cloud (Google managed) with cURL assemble the URL themselves. These errors are easy to make along the way.

1. **Changing the host but not the path.** The endpoint type governs two parts of the URL, the host and the `locations` segment. Update them together.

2. **Applying the regional pattern to a multi-region.** The form `{region}-aiplatform.googleapis.com` belongs to regional endpoints. The multi-region hosts are `aiplatform.us.rep.googleapis.com` and `aiplatform.eu.rep.googleapis.com`, and the global host is `aiplatform.googleapis.com`.

3. **Misjudging where traffic goes.** A global endpoint may use any region with available capacity. The `"us"` endpoint stays among United States regions and `"eu"` among European Union regions. A regional endpoint such as `"europe-west1"` or `"us-east5"` sends requests to that one region only, and serves only Claude Sonnet 4.6 and earlier models.

4. **Trimming the date from an ID.** The listed ID for Claude Haiku 4.5 is `claude-haiku-4-5@20251001`, suffix included. Four deprecated models share that format: Claude Opus 4.5 (`claude-opus-4-5@20251101`), Claude Opus 4.1 (`claude-opus-4-1@20250805`), Claude Opus 4 (`claude-opus-4@20250514`) and Claude Sonnet 4 (`claude-sonnet-4@20250514`).

5. **Assuming one catalog and one calendar.** Regions differ in the Claude models they offer, so a correct ID may still be absent from the chosen region. Search "Claude" in Model Garden, or read Google Cloud's "Anthropic Claude models on Agent Platform" page, before choosing. That page also carries current retirement dates. Google decides lifecycle dates for this offering, and they can differ from the Claude API schedule.